**Collecting everything said about one subject**

Mentions of a project, a colleague or an open issue can be scattered over chat threads, task pages and dashboards. Claude can gather them when you name the subject and the places to look, for instance headcount planning in Slack, in Notion, and in dashboard items on hiring or team size. You make this request in Cowork, the Claude workspace that queries the sources you have connected.